Code that picks a beta header for Claude's computer use tool by model has two cases to handle. Four models, Claude Sonnet 4.6, Opus 4.5, Opus 4.6 and Opus 4.7, take `computer-use-2025-11-24`. The fifth takes `computer-use-2025-01-24`, and it has beta desktop control on every listed platform, from the Claude API and Claude Platform on AWS to both offerings each of Google Cloud, Microsoft Foundry and Amazon Bedrock. That fifth model is Claude Haiku 4.5. The two header strings differ only in the month, `11` or `01`.